`$client->messages->create` sends a basic message request to the Claude API from the Anthropic PHP SDK. It takes PHP named arguments in camelCase, such as `maxTokens`. The example passes `model`, `maxTokens` and `messages`, where each message is an associative array with `role` and `content` keys. The model here is Claude Opus 5.6.

```php
use Anthropic\Client;

$client = new Client();
$message = $client->messages->create(
    model: 'claude-opus-5-6',
    maxTokens: 16000,
    messages: [
        ['role' => 'user', 'content' => 'What is the capital of France?'],
    ],
);
```